Ferry passengers planning island-hopping routes chat for a long time, so the booking app has the API trim history automatically through `context_management`. A new developer wants to add a manually triggered summary on top when a passenger finishes one leg of the trip.

The manual summary is on-demand compaction, a Messages API beta on select models (header `compact-2026-09-04`), and it does not stack with the existing setup. Two rules apply. First, one request cannot hold both `compaction` and `context_management`, the field used for threshold compaction and context editing. Second, threshold compaction (`compact_20260112`) cannot run on any request that carries the signed `compaction` block that the summary call returned.

So the ferry app sends its summary request without `context_management`:

```json
{
  "compaction": {"type": "summarize"}
}
```

It also leaves `compact_20260112` off the follow-up requests that send the block back.